**Q: We're rolling out Claude Desktop on third-party (3P) and don't want the agent searching the web or fetching URLs. Is there an admin setting for that?**

Use `disabledBuiltinTools`. Claude Desktop has two built-in web tools: Web Search, which runs a search-engine query, and Web Fetch, which retrieves a specific URL. To remove both entirely, set the list to:

```json
["WebSearch", "WebFetch"]
```

There is one exception. If you route Web Fetch through your own MCP server, the `"WebFetch"` entry doesn't remove it, and the tool stays available for as long as that routing is in place.